The scope argument of `modernize-review`, the rule-review command in Claude Code's code-modernization plugin, chooses which undecided business rules a person is asked about. It follows the system name, as in `<system> [flagged|p0|all]`, and has three values:

- `flagged`, the default: rules of Priority P0 that have a suspected defect, an SME (subject-matter expert) question or less than High confidence, plus any rule that the brief's open questions name.
- `p0`: every P0 rule.
- `all`: every rule.

Rules already decided in `RULE_REVIEWS.json` are skipped before the scope applies.